# Enterprise Frontier Safeguards and the Covered Model retention default

Anthropic designates a Claude model as a Covered Model when its capabilities are a substantial step up from earlier generations and create elevated risk if misused. Some kinds of misuse only show up across many requests, so the safeguards for these models work over a retained window of usage data instead of judging each request separately.

Claude Fable 5.2, Claude Fable 5.1 and Claude Fable 5 are generally available Covered Models. Every commercial customer can use all three today under the standard Covered Model policies. Those policies include a retention default: prompts and model completions are kept for a minimum of 30 days and are then deleted automatically, unless they are part of a safety investigation or Anthropic is legally required to keep them. Automated safety systems designed to flag harmful content assess the retained data.

Some organizations have privacy or regulatory obligations that make it difficult for Anthropic to be the party holding retained data. Enterprise Frontier Safeguards (EFS) is the offering that Anthropic is introducing for them. EFS has two parts:

1. Automated safety monitoring.
2. An option to keep the retained monitoring data in cloud infrastructure under the customer's control.

The second part addresses where the monitoring data is held, while the first keeps safety monitoring in place.

EFS does not arrive all at once. Its rollout is phased, with the first phase beginning in Fall 2026. Anthropic's announcement is at https://www.anthropic.com/news/enterprise-frontier-safeguards.